Keeping both roles of the beta advisor tool inside the Haiku family leaves a Claude Haiku 4.5 executor exactly one choice. The executor is the request's top-level `model`, and the advisor that guides it is the `model` in the tool definition. Repeating Claude Haiku 4.5 in both places is an invalid pair, even though the Claude API and Claude Platform on AWS each support that model for the tool. The Messages API definition that works, reduced to its type and model, names Claude Haiku 5.5:

```json
{"type": "advisor_20260301", "model": "claude-haiku-5-5"}
```